`telegram-media-post-brief` is one of the skills shipped in Telegram Posts Skills - Automations.app, a plugin on the Claude marketplace. It prepares briefs, or plans, for Telegram posts built around an image, a document, a media album or an attachment. The plugin's listing says the briefs come with clear captions, asset order, accessible context, rights, and safe attachment handling.